**When a fallback attempt runs at the model's default effort**

Three situations put a server-side fallback attempt in the Claude Messages API at the substitute model's default effort: the request names no effort level, the model lacks support for the level, or the entry passes `null`. An entry that omits the setting otherwise inherits the request's level (`low`, `medium`, `high`, `xhigh` or `max`), provided the model supports it with the attempt's `thinking`. The rules hold with the `server-side-fallback-2026-07-01` beta header and concern `effort` inside a `fallbacks` entry's `output_config`.

```json
{
  "fallbacks": [
    {"model": "<substitute model>", "output_config": {"effort": null}}
  ]
}
```